Marta runs accounts receivable for a small print shop, and a developer set up one-click buttons in her email assistant's chat. She has been noting each button she presses in a spreadsheet so that she can later say which reminders went out.

The spreadsheet duplicates something the design already covers. Her assistant follows the Actions Specification (v2) of the email-agent demo in the anthropics/claude-agent-sdk-demos repository, where an action is a specific operation that a user triggers with one click. Every action execution is logged to `.logs/actions/{date}.jsonl`, and these JSONL files live under `agent/custom_scripts/.logs/actions/`.

The log has two purposes: an audit trail and debugging. To check what ran on a given day, Marta's developer opens the file named for that date and reads the recorded executions.